An in-house M&A lawyer wants a first draft of a board consent for an asset purchase, with no signing date set. She worries that Claude will refuse because the deal is large.

The written-consent skill in the corporate-legal plugin (anthropics/claude-for-legal) is set up to flag automatically any action that looks like a major one-off, but the flag alone is not a block. She can proceed. The flag is a prompt to think about whether a clean draft adapted from precedent is sufficient for this particular action.

Because she has not asked for a same-day signature, her request follows the normal flow. The "Outside counsel review recommended" flag applies, and Claude confirms with her before going on, but there is no hard stop on that ground. That stop requires a major action together with a same-day signature request.